Aiko is a solutions architect writing a proposal for a logistics client. The client's developers work in C#, and its platform group has settled on Foundry as the way to reach Claude. Her proposal needs one line naming the Anthropic library that matches this choice, and she does not want to guess.

The name to write down is `Anthropic.Foundry`. Within the Anthropic C# SDK it is the Foundry provider, the package made for that platform. It is one of seven packages in the anthropics/anthropic-sdk-csharp workspace, next to the core SDK package `Anthropic`, the `Anthropic.Mcp` helpers, and providers for Bedrock, Vertex AI, AWS and Google Cloud.

If the client asks how the package has evolved, Aiko can send them to the changelog that belongs to `Anthropic.Foundry`. The workspace's top-level changelog would not help, since it lists the packages without their release notes.